# Decision Guide: Can My MCP Server Rely on a Grouping Standard Yet?

Authors of Model Context Protocol (MCP) servers with long lists of primitives (Tools, Resources, Prompts, Tasks) may wonder what the Progressive Disclosure Working Group (WG) offers them today. The answer depends on what they need.

**If you want a convention to follow:** "MCP Grouping Convention v0.1" is only a proposed item on the group's agenda, and its champion is still to be determined. It is planned as a documented pattern for grouping primitives, not as a spec.

**If you want evaluation results in one place:** a dedicated repository section for implementations and evaluation results is also at the Proposed stage, with no champion named.

**If you want to know whether grouping becomes a convention or a protocol extension:** that recommendation is the group's medium-term success criterion, and it may come out as a convention, a protocol extension or both. It sits between the short-term aim, documented consensus on requirements and evaluation of existing approaches, and the long-term aim, an interoperable grouping convention across MCP servers and clients.

**If you want the spec itself changed:** agreement inside the WG is necessary but not sufficient. An additive change needs Core Maintainer approval once the WG has reached consensus. A breaking or fundamental change needs both of those and a wider review too.

**If you want clients to be forced to support a pattern:** the group can document patterns but cannot require specific client or server behavior.